**`speed`: omit it unless server and provider both agree**

The `speed` field (`Speed` in C# and Go) lets an agent in self-hosted Claude Managed Agents request fast mode with the value `"fast"`. It is safe to include only when two separate parties support fast mode for the agent's model. The first is your server: without its acceptance, saving the agent fails with `fast speed not supported for model`. The second is your inference provider: if it doesn't serve the model in fast mode, the save goes through but turns can fail.